**WebFetch results in Claude Code 2.1.359**

WebFetch, the Claude Code tool that fetches web pages, began returning more details in version 2.1.359, released January 5, 2027. For a page, it includes the authors and dates. For a YouTube video, it includes four items: the channel, the date, the length and the description.